**Questions and answers about Eraser's tools for Claude**

*What is the Eraser listing?*
It is an entry in the Claude marketplace, found at claude.com/marketplace/plugins/eraser. With it, people work on the contents of their Eraser workspace without leaving Claude: diagrams, documents and files can be generated, created, read and updated from there.

*How many tools does it provide?*
Ten. A tool here means a named operation that Claude can call. The listing gives them in this order:

1. `get`
2. `list`
3. `search`
4. `generate`
5. `generateEdit`
6. `create`
7. `update`
8. `delete`
9. `export`
10. `selectTeam`

*Are all the names single lowercase words?*
Eight are. The two exceptions, `generateEdit` and `selectTeam`, join two words and capitalize the second.

*Does the tool set include deletion and export?*
Yes. Both `delete` and `export` are on the list, even though the listing's opening description names only generating, creating, reading and updating.

*What tasks does the listing suggest?*
It says that an agent can produce a complete diagram from a natural-language description of a system, that code or conversations can become rich technical docs, and that files can be managed across the workspace.

*Where do changes go?*
The listing says that they are all saved to the user's Eraser account and can be accessed from the Eraser app.